The `signature` key appears in each thinking block, the part of an assistant message that holds Claude's reasoning when extended thinking is enabled. Its value is a cryptographic signature. It ensures that the thinking text hasn't been modified when the message is included in future conversation turns. Modifying the thinking text makes signature validation fail, as the Claude Academy course "Claude with Google Cloud's Vertex AI" explains.